# Code review: labelling a session thread's agent

A teammate submitted this Python helper for the parsed JSON of a Managed Agents session thread, as returned by the Claude API's beta Archive Session Thread endpoint:

```python
def label(thread):
    agent = thread["agent"]
    return f'{agent["name"]} ({agent["id"]} v{agent["version"]})'
```

**The helper assumes one shape, but there are three.** A thread's `agent` is the resolved definition as it stood at thread creation, and its `type` may be `"agent"`, `"advisor"` or `"inline"`. The helper only fits `"agent"`, which carries `id`, `version`, `name`, `description`, `model`, `system`, `tools`, `skills`, `mcp_servers` and `execution_identity`.

**Inline agents break it.** An `"inline"` agent is unsaved and has no Agent resource, because it is defined in a workflow run's plan or when a thread is spawned. The lookups of `id` and `version` fail. Its `name` is available, though the server may have assigned it. An `"advisor"` has only `type` and `model`.

```python
def label(thread):
    agent = thread["agent"]
    if agent["type"] == "agent":
        return f'{agent["name"]} ({agent["id"]} v{agent["version"]})'
    if agent["type"] == "inline":
        return f'{agent["name"]} (inline)'
    return f'advisor: {agent["model"]}'
```

**Two notes for follow-up work.** If the label later shows the execution principal, `execution_identity` needs no presence check on type `"agent"`. It is always there, snapshotted from the agent at session creation, and reads `{"type": "service_account"}` when runs carry no customer-named principal. On an inline agent, the same field is the session's execution principal. If the label should list the multiagent roster, fetch it from `Session.agent`, since the thread's copy does not repeat it.